**So when is an async-tools conversation actually over? Claude doesn't always call a tool.**

A response without `tool_use` blocks means Claude ended its turn, which isn't the end while a call is running. With async tools on the Claude Messages API, a call you answered with `"status": "running"` still needs its final result. Store the response, wait up to your idle limit for a call to finish, and send the late results in the next request. Anthropic's Python loop returns here only if no late result arrives:

```python
if not calls:
    add_response(response.content)                  # stores it unless empty
    late_results = take_finished(MAX_IDLE_SECONDS)  # waits, returns final results
    if not late_results:
        return
    add_results(late_results)                       # puts them in a user message
    continue
```

The example sets `MAX_IDLE_SECONDS` to 1800. Choose a value longer than your slowest tool takes.